**Refusing browser-link requests from MCP servers while keeping forms**

To have Claude Code turn down URL-mode requests from an MCP server but still show form requests in the dialog, a hook reads `mode` from its input with `jq` and exits 2, which declines, when the value is `url`. Unreadable input is declined too, while an absent `mode` is treated as an empty string and reaches the dialog.

```bash
#!/bin/bash
MODE=$(jq -er '.mode // ""') || exit 2
if [ "$MODE" = "url" ]; then exit 2; fi
```

A machine lacking `jq` makes this script decline everything, so `jq` must be installed beforehand. The script belongs on the `Elicitation` hook event.